**Claude Desktop updates without an administrator prompt on Macs**

An organization whose Mac users work in standard accounts can have Claude Desktop updates install without any prompt for an administrator. What makes this possible is the installer chosen when the app is distributed to MDM-enrolled devices. For those Macs, the package to send out is the Claude Desktop `.pkg`, at version 7.37095.0 or any later version.